**Our PMs are nervous. Can the launch-watcher agent in claude-for-legal put a hold on their launch or message them about it?**

Its definition rules out both. The launch-watcher agent in the Product Counsel Plugin is limited to flagging. It does not block launches and makes no ticket status changes in the tracker. Product managers don't get pinged directly either: the agent posts to the legal channel, and counsel reaches out if needed. Full launch reviews are also outside its job, since the agent flags a ticket and a human does the reviewing.